Facebook link posts under 80 characters get more engagement, and questions prompt comments, according to guidance in Anthropic's marketing plugin, which also suggests keeping the tone there conversational. On Instagram the same guidance favors visual-first captions with a storytelling hook, line breaks, and hashtags moved to the end or into the first comment. These recommendations are part of the channel best practices in the plugin's `content-creation` skill.